`summary_prompt` is a `compaction_control` key in the Anthropic Python SDK (0.74.1 or later) that supplies a custom prompt for the summary replacing history when `tool_runner` compacts. It helps when specific information must be preserved. The November 24, 2025 Claude Cookbook gives this example and recommends server-side compaction for Opus 4.6.

```python
compaction_control={
    "enabled": True,
    "summary_prompt": """You are processing customer support tickets from a queue.
Create a focused summary that preserves:
1. **COMPLETED TICKETS**: For each ticket you've fully processed:
- Ticket ID and customer name
- Issue category and priority assigned
- Team routed to
- Brief outcome
2. **PROGRESS STATUS**:
- How many tickets you've completed
- Approximately how many remain in the queue
3. **NEXT STEPS**: Continue processing the next ticket
Format with clear sections and wrap in <summary></summary> tags."""
}
```